Planning comes first when many latency changes to a Claude API workload are compared on an eval. After agreement, the current setup runs as a baseline, five decision rules are recorded, and the plan is priced with the closing re-run held back. Caching is measured third, followed by a joint sweep of model, effort and thinking. Fourth, the remaining changes are each measured once and then combined. Two results are chosen, each kept change is taken out once, and a fresh pass re-runs both results. These seven steps, in that order, are the measured search.